**Q: I heard the old computer use tool is dead on Claude Fable 5.2. We run on Amazon Bedrock, so do we have to rewrite now?**

Amazon Bedrock is the exception. There, Claude Fable 5.2 and Claude Mythos 5.2 both accept the earlier computer use tool, `computer_20251124`. With the InvokeModel API, include `computer-use-2025-11-24` in the `anthropic_beta` array of the request body, as in this JSON fragment:

```json
"anthropic_beta": ["computer-use-2025-11-24"]
```

What you heard applies to every other platform: outside Amazon Bedrock, a `tools` entry of type `computer_20251124` returns a 400 error on Claude Fable 5.2. Any code you run on those platforms needs the `computer_toolset_20260801` toolset instead.